**Q: We already watch all our services in one monitoring platform, and I'd love not to open a separate dashboard just for our Claude calls. Can I see them alongside everything else?**

You can, with Anthropic's OpenTelemetry export, which is in beta. It lets API customers follow Messages API requests and Claude Managed Agents sessions inside their own observability platform, so Claude activity appears next to the rest of their systems. The condition is that your platform accepts OTLP, the OpenTelemetry protocol, because the export delivers traces to any platform that does. Anthropic announced the feature on October 14, 2026.